Three tool servers at a moving company answer Claude's questions about truck availability, and all three sit in one small subnet. The developer who set up the private connection allowed the whole company address range because it was quicker. She now worries that a crafted request could be steered to some unrelated internal machine.

That attack is server-side request forgery (SSRF). In an MCP tunnel on Claude Platform, a research preview feature, the proxy's primary defense against it is the `upstream.allowed_ips` setting. It should hold the smallest CIDR ranges (blocks of IP addresses) that still cover the MCP servers behind the tunnel. For the moving company, that means removing the company-wide range and listing only ranges tight enough to contain the three servers' addresses.